Kofi, a freelance translator on the Pro plan, has spent ten minutes in the Claude app on his phone looking for a way to require a texted code at sign-in. The feature he wants is two-step verification by text message, and it can be turned on only in a web browser.

1. Open claude.ai in a browser and sign in.
2. Click the profile icon in the bottom-left corner and go to Settings > Account.
3. Find the Two-step verification section and click "Set up" beside Text message codes.
4. Type the phone number and click "Text me a code."
5. Enter the six-digit code from the text and click "Confirm."

A message beginning "Two-step verification is on" tells Kofi it worked. He should use a mobile number he plans to keep, since without texts at it he can't sign in.